**Q: I assumed `BetaMessageBatchIndividualResponse` was the shape of the whole response body when fetching batch results from the Claude API, but parsing the body as one JSON object fails. What am I missing?**

That type describes one line of the response, not the response as a whole. `GET /v1/messages/batches/{message_batch_id}/results` streams a `.jsonl` file in which each line is its own JSON object containing the result of a single request in the Message Batch. So each line is a `BetaMessageBatchIndividualResponse`, and the file is a sequence of them. Parse per line, as in this Python example that reads a saved copy of the results:

```python
import json

with open("results.jsonl") as f:
    for line in f:
        item = json.loads(line)
        print(item["custom_id"], item["result"]["type"])
```